Omnichannel support, in Anthropic's financial services guide to building autonomous AI agents, means consistent customer experiences across all touchpoints. Bedrock's unified API deploys a single Claude agent that preserves context across channels, with Amazon Lex for voice, Amazon Pinpoint for mobile and AWS AppSync for real-time synchronization. The guide's illustration is a mortgage application begun on mobile and continued with a branch representative, during which Claude keeps full context and prepares documentation via Textract.